The Wolfram MCP Server, as listed in the Claude Marketplace, provides three tools. Their names are WolframContext, WolframLanguageEvaluator and WolframAlpha. The server itself integrates Wolfram Language and Wolfram|Alpha, and the Wolfram listing says this gives an AI environment access to curated data and sophisticated algorithms. Users can add the server to Claude from the listing.